Some rules in a Claude Code project cannot be allowed to be skipped. Writing such a rule in `CLAUDE.md` or in a skill still leaves it dependent on Claude following an instruction, because that is what both of those surfaces contain. Enforcement needs something that executes as code. Of the three places to put rules in Claude Code, the one that does this is a hook.